# Choosing a Capability access option for a Claude Enterprise custom role

On Claude Enterprise plans, a custom role grants capabilities (features such as Cowork or Claude Code) to members whose role is set to "Custom." The role's Capabilities tab has a **Capability access** option that can replace toggling features one by one.

| Option | What the role gets | New capabilities at launch | Computer use (beta) |
|---|---|---|---|
| All capabilities | Everything, including beta and research preview | Added automatically | Included |
| All generally available | Every generally available capability | Added automatically | Not included, with one exception below |
| Only selected | The capabilities you select | Not added | Only if selected |

**Choose "All capabilities"** for a group that should try beta and research preview features.

**Choose "All generally available"** when a group should keep up with launches but only needs generally available features.

**Choose "Only selected"** when you want to decide on each capability yourself.

## Two details to check first

Computer use lets Claude see the screen and use the apps that the user allows, and it is rolling out to organizations gradually. Roles on "All generally available" don't include it, unless they're left selected when you turn computer use on.

Computer access and Routines (now listed as Scheduled tasks) are treated differently, because both "All" options include them automatically. If either is on for your organization, custom roles that include Chat, Claude Code, Cowork, Chat and Cowork unified, or Claude in Chrome also have it turned on. Each can be restricted by turning it off under **Remote sessions** on the Capabilities tab.

No option grants a feature that is disabled at the organization level.